**Same Bedrock token, two callers: a Python service and a raw HTTP script**

*One of our jobs uses Anthropic's Python SDK and another builds HTTP requests by hand. Both call Claude in Amazon Bedrock with a bearer token. Is the token supplied the same way in each?*

No, the mechanism depends on the caller. For the SDK job, put the bearer token (AWS calls it an Amazon Bedrock API key) in an environment variable:

```bash
export AWS_BEARER_TOKEN_BEDROCK="<token>"
```

The hand-built requests to the `bedrock-mantle` endpoint carry the token in a header, and that header replaces signing each request. Either of these forms works:

```
x-api-key: <token>
```

```
Authorization: Bearer <token>
```

With direct HTTP, also leave out the request-signing parts, such as the `x-amz-security-token` header.